**My rule for the migration: grep for `httpx` and `output_format` has to return zero lines before we ship. Too strict?**

Yes. After moving to the `anthropic` Python SDK 1.x, the goal is that every leftover hit for an old pattern has a reason to stay, not that the count reaches zero. Valid reasons include `httpx` use that has nothing to do with the SDK (which moved to the `httpx2` fork), `Raw*` names, and `output_format=Model` passed to a helper method. This call, for example, is correct on 1.x:

```python
client.beta.messages.parse(..., output_format=Order)
```

Go through the remaining hits one at a time and write the reason next to each in your upgrade notes. A hit that you can't justify is a call site to fix.